**Which Claude models accept a 2576-pixel edge?**

An image up to 2576 pixels on a side and up to 4784 visual tokens fits the budget of high-resolution-tier Claude models, with claude-fable-5 and claude-sonnet-5 as examples. A visual token corresponds to a patch of 28 by 28 pixels. If your model is on the standard resolution tier instead, the number to remember is 1568 twice over: it is the longest allowed side in pixels and also the maximum visual token cost.